**Since the tool runner is the easy path, should every Claude tool-use app be built on it?**

Not every one. The tool runner, in beta in Anthropic's client SDKs, runs tools automatically when Claude calls them. Use the manual tool-use loop instead when the application needs any of these:

1. Human-in-the-loop approval, where a person confirms a tool call before it runs.
2. Custom logging.
3. Conditional execution, where your code decides whether a requested tool runs at all.

In the manual loop, your own code handles tool calls, tool results and conversation management. An agent that may only restart a server after an operator agrees belongs in the manual loop. An assistant that looks up the weather and adds numbers, with none of those three needs, fits the tool runner.